**Q: I review the tool surface of anything we add to Claude. Which tools come with the Origin plugin, and how many are there?**

There are two. The listing for Origin, a plugin in the Claude marketplace for seeing what AI agents are doing across an endpoint fleet, shows these tool names:

```
analytics_describe_schema
analytics_query
```

Both names begin with the `analytics_` prefix. The same listing describes the product as Origin Analytics, which it says connects Claude to live endpoint telemetry through a typed analytics graph spanning endpoints, identities, sessions, prompts, and files. For your review, `analytics_describe_schema` and `analytics_query` are the full list shown under the plugin's tools.